**Message threads: where they run and what they lack**

Message threads are offered in beta, with the header `message-threads-2026-08-12`, on the Claude API, Claude Platform on AWS, Claude Models on Google Cloud (Anthropic managed), and Claude in Microsoft Foundry. You create and continue a thread through the `thread` parameter of a Messages API request. There is no API for listing threads, reading a thread, or deleting a thread.